Players of a browser-based text adventure type a command and then watch a spinner while the PHP backend waits for Claude's whole scene description. The game would feel livelier if the narration started appearing sooner.

Streaming fits this case: the Claude API sends the response as a series of events, and the Anthropic PHP SDK exposes it through `$client->messages->createStream(...)`. The method takes named parameters and returns a stream that a plain `foreach` loop walks through, one event at a time.

```php
$stream = $client->messages->createStream(
    model: 'claude-opus-5-6',
    maxTokens: 64000,
    messages: [
        ['role' => 'user', 'content' => 'Describe the abandoned lighthouse'],
    ],
);

foreach ($stream as $event) {
    // handle each event as it arrives
}
```

The named-parameter form (`model:`, `maxTokens:`, `messages:`) works only on SDK v0.5.0 or later. Releases up to v0.4.0 expected one `$params` array.